**Q: We're on the Claude Team plan. Can I restrict who shares artifacts with people outside our company, or is that only for Enterprise?**

Admin settings for artifacts exist on both Team and Enterprise plans, so your Team plan is covered. They control two things: which templates members can use, and who can share outside the organization. The second setting is the one that you're asking about. Anthropic's Artifacts admin guide for Team and Enterprise plans explains both controls and shows where to change each setting, so that is the place to look when you are ready to restrict external sharing.